**Chart.js, Grid.js, and Mermaid in artifacts on 3P deployments**

Artifacts using Chart.js, Grid.js, or Mermaid used to lose those libraries when a certain admin setting was applied on third-party (3P) Claude Desktop deployments. Beginning with version 2.37337.1, released 2026-10-13, all three came bundled in the app and were no longer switched off by that setting, which is `disableNonessentialServices`.